**We've run Claude migrations by instinct for a while and done fine. What would a structured model × effort walk test that we'd likely overlook?**

Cheap cells are the ones that get overlooked, judging by replays of two real migration programs. A cell is a model tier paired with an effort level, and each program left one inexpensive cell unrun. On the ordinary-workload eval, the program never tried the next tier below its winner. On the frontier-hard eval, it never tried the mid tier at low effort, although that cell was projected cheaper than the cells it actually ran. The walk fires both probes because its rule after a pass is to step down a tier into cells projected under the current best cost. Neither result is known, since neither probe ran.